**Decision guide: how will clients reach Claude Gateway on Cloud Run?**

The Claude Gateway Terraform module for Cloud Run (anthropics/claude-code, `examples/gateway/gcp/terraform`) starts every deployment with `ingress = "INGRESS_TRAFFIC_INTERNAL_ONLY"`, which means the service has no public URL. Pick the case below that matches the environment.

**Clients are inside the VPC.** Keep the default. Internal-only ingress allows access from within the VPC, the private network where the gateway is deployed.

**Clients are on a corporate on-prem network and will use the `run.app` URL.** Keep the default, and confirm that three things exist first. The VPC needs a Private Service Connect endpoint for Google APIs, which serves as an internal VIP (virtual IP address). A Cloud DNS private zone for `run.app` has to point `*.run.app` at that endpoint's IP. On-prem traffic must be routed to the endpoint through Cloud VPN or Interconnect.

**This is a greenfield trial and that networking is not there.** Finish the OAuth bootstrap from inside the VPC. One way is to proxy a browser through a VM in the VPC, using an SSH SOCKS tunnel over IAP (Identity-Aware Proxy).

**The gateway needs a custom internal hostname or the team's own TLS certificate.** Change the ingress value:

```hcl
ingress = "INGRESS_TRAFFIC_INTERNAL_LOAD_BALANCER"
```

Then front the service with an internal Application Load Balancer that the team provisions itself, because the module does not create one.